In-app Workforce Identity sign-in is the recommended way for Claude Desktop on 3P users to reach Google Cloud's Agent Platform (formerly Vertex AI) when they sign in with Microsoft Entra ID, Okta or another identity provider and have no Google accounts. They use their corporate identity inside the app. An alternative exists: the organization can give these users Google identities backed by its identity provider and then use in-app Google sign-in.